Which product produced a given remote session in the Claude Enterprise Compliance API? A session from the new projects experience is labeled `claude_projects`. A Claude Tag session begun in Slack is labeled `claude_tag`. Cloud Cowork work is labeled `cowork_remote`, whether it began on claude.ai web or mobile or came from a cloud run of a scheduled task. The label may also be `null` instead of a string. It is stored in the session's `product_surface` field.